A bike-rental company already uses one encryption key for the workspace behind its support bot. A developer now wants the same key for a new route-suggestion workspace, and his draft swaps the old identifier for the new one.

That draft needs fixing. When a key policy for customer-managed encryption keys (CMEK) on Claude Platform on AWS lists workspaces, each list must include every workspace the key is already attached to. He should add the new entry and leave the support bot's entry in place.

The rule holds for both kinds of list. If the policy names compartment IDs in the `StringEquals` entry, that array holds both workspaces' compartment IDs. If it uses arrays of full workspace ARNs as the `aws:SourceArn` value, the array in each service principal statement holds both ARNs.